**Why an older Cowork task doesn't turn up in search results**

A person who used Claude Cowork before moving to the unified Claude experience may look for a past task and get no match. The task still carries over and can be found by name in **Recents**, or in **Library** with the new look. The gap comes from the scope of search, which includes chats and new conversations but leaves out older Cowork tasks. It applies to accounts where chat and Cowork share a conversation: Pro, Max, and Ultra, plus Team and Enterprise with **Chat and Cowork unified** on.